**Q: Our Claude API bill is too high, so I cut `max_tokens` to make the model more concise. Now turns get cut off instead of shortened. Why?**

The model never sees `max_tokens`. That parameter caps the length of a single response invisibly, so lowering it gives the model no reason to economize. Turns that needed the extra room are discarded, and you are still billed for them. On Anthropic's internal repository-task benchmark, Claude Opus 5.5 cost $5.38 USD per solved task at list prices at both 16,384 and 64,000, while the lower cap ended 25% of attempts. To spend less, lower the effort parameter, which governs how much thinking, tool calling, and self-verification the model does. The model can see effort, and lower effort usually generates fewer tokens.